The Message Batches API supports up to 300k output tokens when the beta header `output-300k-2026-03-24` is sent, on these models: Claude Haiku 5.5, Claude Sonnet 4.6, Sonnet 5 and Sonnet 5.5, and Claude Opus 4.6, Opus 4.7, Opus 4.8, Opus 5 and Opus 5.5. The synchronous Messages API has its own limit, which is 128K output tokens on Claude Fable 5.2, Claude Opus 5.6, Claude Sonnet 5.6 and Claude Haiku 5.5. Of those four latest models, Haiku 5.5 is the only one on the 300k list.